**Beta**, shown as a badge on an MCP tunnel's page in claude.ai, marks that tunnel as a research preview tunnel. **Beta token** on the page means the same, and so does the absence of a **Connect tokens** section. Any one of the three signs is enough. An owner of such a tunnel first reads the guidance on upgrading from research preview, before configuring the Claude Enterprise MCP tunnel stack.